**If I give Claude in Chrome a long job and then go read something in another tab, will it stop? I'd hate to sit and watch it the whole time.**

It keeps going. The Claude in Chrome extension handles complex, multi-step workflows in the background and continues working when you switch tabs. The condition is that Chrome must stay open.

To avoid checking back constantly, enable notifications. Claude in Chrome then alerts you in two cases: when Claude requires your permission and when it completes a task. You can concentrate on other work while Claude processes the task, and return when an alert tells you that your input is needed or the job is finished.